**Q: Security controls in Claude Managed Agents for Amazon Bedrock? Does it need a separate review process?**

A: Three controls are included with Claude Managed Agents for Amazon Bedrock: encryption at rest, IAM policies and CloudTrail. Anthropic says security and compliance teams can govern agents through their usual Bedrock reviews and policies, so the governance already used on Bedrock applies to these agents too. The service, which Anthropic announced in public preview, lets Bedrock customers build and deploy autonomous agents with Claude. AWS operates it, and prompts, outputs, agent memory and session history stay within AWS.